The charter of the MCP Tasks and Events Working Group describes how Model Context Protocol (MCP) clients currently learn about server-side updates: they poll, or they hold an SSE connection open. It commits the group to specifying a standardized callback mechanism, webhooks or something similar, through which servers push notifications when new data is available. The mechanism is to come with defined ordering guarantees that hold across all transports.